A useful decision not to bid says three things: which mandatory requirement blocks the bid, how far short the organization falls, and what would turn a later recompete into a real target. In one invented case, Section L of a solicitation demands 3 federal contracts over USD 500k in 5 years, the bidder has 1 contract (USD 310k, 2024), and the work recompetes in 2029. Claude issues a NO-BID instead of starting the technical approach. This check for hard disqualifiers ahead of drafting comes from grant-rfp-writer, a skill in Anthropic's small-business plugin.